With `web_tools.allowed_domains`, a self-hosted Claude Managed Agents server confines its agents to the domains you list plus their subdomains. Its counterpart, `web_tools.blocked_domains`, blocks the domains you list. Choose one of the two, since they can't be combined. Neither list limits search queries: each query still goes to the search service. Adding either setting also turns on the `web_search` and `web_fetch` tools.